Aisha's product team at a health analytics firm wants to try Claude Fable 5 on marketing copy, but the firm's first-party (1P) API organization has zero data retention (ZDR) enabled, and other teams depend on it. Claude Fable 5 is a Covered Model that requires 30-day data retention, so ZDR blocks it. She has two options. The narrower one is to enable standard retention in a dedicated workspace under Workspace > Manage > Privacy Controls, which leaves ZDR in place for the other workspaces. The broader one is to ask the Anthropic account team to remove ZDR from the organization entirely. The dedicated workspace suits Aisha, since the other teams keep their setting. Neither configuration is covered under Anthropic's Business Associate Agreement (BAA), so no protected health information (PHI) may be submitted through them.